# Worked example: which signatures does this checkpoint need?

A self-maintained verifier for the Access Transparency transparency log (beta) supports both ECDSA and ML-DSA-65. A checkpoint is the log's signed commitment to its entries. The four cases below are illustrative.

**Setup.** The verifier downloads the key set, hashes each base64-decoded `public_key` with SHA-256, and drops any key whose result is absent from Anthropic's Published key fingerprints table or whose algorithm it lacks. Signing dates come from that table.

**Case 1: fetched January 20, 2027.** The required keys are those the table lists as signing that day, minus the ML-DSA-65 key, which is left out before February 12, 2027. A valid ECDSA signature is still needed.

**Case 2: fetched March 1, 2027.** Suppose the table lists an ECDSA key and the ML-DSA-65 key as signing. Both are required. If the served key set omits the ML-DSA-65 key, the requirement stands and the checkpoint is rejected. A missing signature line or a failing signature has the same result.

**Case 3: fetched on the switch date of a planned rotation.** The checkpoint names either the old ECDSA key or the new one, and the named key is the one required.

**Case 4: the January checkpoint, reloaded from storage in March.** It needs just one valid signature from a key that was signing when it was saved, so its ECDSA signature is sufficient.

**Matching a line to a key.** Among signature lines named for your origin, pick the one whose first 4 decoded bytes equal the key's `key_hash`. The remaining bytes are verified with `public_key`.

A verifier that ends up requiring no key, for example one supporting none of the algorithms, rejects a newly fetched checkpoint.